**The `messages/batches/retrieve` endpoint**

The retrieval endpoint of the Claude Message Batches API, `messages/batches/retrieve`, returns the current state of one Message Batch, a group of Messages requests processed asynchronously. Polling it requires the batch's `id`, which comes back in the response when the batch is created and can also be found by listing batches. The Claude Console offers another way to monitor the same state. In the Python SDK the call looks like this:

```python
import anthropic

client = anthropic.Anthropic()

message_batch = client.messages.batches.retrieve("msgbatch_01HkcTjaV5uDC8jWR4ZsDV8d")
print(message_batch.processing_status)
```